**Q: Say a cron job relaunches my TypeScript worker after the Claude Managed Agents turn has already finished. Will the reference custom tool loop sit there forever waiting for events?**

No. The reference custom tool loop is Anthropic's TypeScript pattern for answering tool calls in a Managed Agents session (`client.beta.sessions`). On startup it reads the session's history before anything else. If the most recent turn there is over, it ends straight away.

That behavior also fixes your order of operations. Send the `user.message` first, then start the loop. Reverse those steps on a session whose last turn is finished, and the loop quits before your new message exists. The simpler streaming loop uses the opposite order, with the stream opened before the message is sent.